Built-in reference knowledge may at some point fall short of what a Mintlify task requires. For that case, Claude can turn to Mintlify's published docs for real-time reference. The connection is called a live documentation lookup, and it is part of the Mintlify plugin listed in the plugin marketplace on claude.com.